When the retry of a declined request has to come from the caller's side, there are two options on Claude Platform: one setting on the SDK client (client-side fallback, in beta) or custom retry code. For one model that returns safety-classifier refusals, these two are the only approaches that work, because the API-run retry known as server-side fallback (also in beta) isn't supported for it. That exception is Claude Haiku 5.5.